`bootstrapUrl` points Claude Desktop at a bootstrap server, the HTTPS endpoint that returns each user's configuration, and a device's own configuration can set it together with a connection to an inference provider. If the server last named a different connection from the device's, Claude Desktop 20.24353.0 or later waits at launch for a valid connection from the server. Users can't start sessions while the app waits, and scheduled tasks don't run.